**I assumed the compliance check in UGC Video Ads Skills - Automations.app only applies to a finished edit. Is that so?**

No, it applies to earlier material as well. The `ugc-compliance-qa` skill in the UGC Video Ads Skills - Automations.app plugin reviews a user-generated content (UGC) video ad in any of four forms: a script, a storyboard, footage or an edit. Its description in the Claude marketplace says that the review looks at truthful claims, endorsements, disclosure, user consent, policy fit and production readiness. A script or a storyboard can therefore go through `ugc-compliance-qa` just as footage or an edit can.